# Team convention: always spell out `workflows` on Managed Agents agents

This convention covers every Claude Managed Agents (beta) agent we define with the `multiagent_20261001` type. Dynamic workflows let such an agent write a program that runs many agents in phases in the background.

**Default position.** An agent that uses other agents gets dynamic workflows turned on. We deviate for two reasons only: the requester has said not to use workflows, or has asked to keep the agent's cost down. A general description of the job is neither, and a requester who never mentioned workflows has not declined them.

**Writing "on".** State it explicitly and give the session a budget, since each agent in a workflow run uses tokens. In the Python SDK:

```python
multiagent={"type": "multiagent_20261001", "workflows": {"type": "enabled"}}
```

```python
session = client.beta.sessions.create(
    agent=orchestrator.id, environment_id=env.id, async_tools={"type": "enabled"},
    budget={"type": "limit", "max_list_cost": {"amount": "2500", "currency": "USD"}},
)
```

Here `orchestrator` is the agent and `env` the environment created earlier. The amount is in cents, so this cap is $25.

**Writing "off".** Deleting the member does not work, because this type enables workflows by default. The off switch is `"workflows": {"type": "disabled"}`.

**Agents arriving from the `coordinator` type.** They follow the same rule: `workflows: {"type": "enabled"}` unless one of the two reasons applies. The `agents.update()` call that changes the type also carries a `system` prompt line saying when to start a run, such as "For a change across many files, start a workflow run that reviews them in parallel."

**Naming.** In tickets, write "Managed Agents dynamic workflows". Claude Code's `Workflow` tool shares the phrase and is unrelated to this setting.